**Q: I'm new to purchasing. What volume information does Claude for Manufacturing's `supplier-quote-request` skill put in a request to suppliers, and why so much?**

This skill in Anthropic's plugin builds what it calls the demand picture: three labelled figures covering historical usage, open demand, and forecast volume clearly labelled as a forecast. Each figure carries its window and as-of date, or else an explicit statement of absence such as "no forecast supplied." One of the skill's examples for open demand reads "2 open work orders, 440 pieces, due 2026-09-14, as of the 2026-08-31 export."

The skill gives two reasons. Suppliers price 100 a year very differently from 10,000 a year, and they cannot price against a missing row. A package that states only the absence of usage therefore has no demand picture.